An effort of 1-2 hours is labeled a quick win, half a day is moderate, and multi-day work is substantial. One of these estimates accompanies every content gap recommendation, together with the target topic or keyword, the reason it matters in terms of search demand, competitor coverage and funnel stage, a recommended format, and a high, medium or low priority. The recommendations come from the `/seo-audit` skill of the marketing plugin in Anthropic's anthropics/knowledge-work-plugins repository.